`allowed_domains` lists intersect and `blocked_domains` lists union along the path to a thread in a multiagent Claude Managed Agents session. That path includes the roster agent (an agent the coordinator can call), every agent that called it, and the coordinator with its current lists. All of them apply at once to `web_search` and `web_fetch`. A host must pass each allow-list on the path, and one block-list is enough to exclude it. A roster agent can therefore narrow its web access but never widen it.